At an architecture practice, office manager Lena keeps a shared note of house guidance that staff paste into every new conversation with Claude. She asks IT whether the company can supply that text centrally.

The setting to look at in Claude Desktop on 3P (third-party deployments) is the managed-configuration key `organizationInstructions`, which the app calls "Organization instructions". It belongs to the Capabilities category, as do two other keys that IT may review in the same pass: `disableDeepLinkRegistration` ("Disable claude:// deep-link handling") and `claudeAiImport` ("Claude.ai data import").

Each of the three also works with the Admin Console. The standard routes apply as well: unless a label in the key's entry says otherwise, IT can put it in an MDM (mobile device management) profile or the local configuration file, or have a bootstrap server return it.